An answer key exists for the "Ship Your First Managed Agent" workshop, in `solutions/`, and Claude Code is forbidden to open it. What it may draw on are the comments on the stub functions and the `anthropic` package already installed. It also leaves `provided.py`, `state.py`, `check.py` and `cleanup.py` unchanged, writing its code in `agent.py` and modifying the optional prompt, memory-seed and skill files only on request. These boundaries appear among the rules in the workshop's CLAUDE.md in anthropics/cwc-workshops.